A software agency's lawyer is closing a deal with a freelance developer. He wants to know who will own the work under the contract, and whether the third-party libraries in the delivered code fit company rules. Two skills in the `ip-legal` plugin of Anthropic's claude-for-legal repository divide this work.

The ip-clause-review skill reviews intellectual property clauses in MSAs, SOWs, licenses and contractor agreements, so the freelancer's contract goes there. The oss-review skill checks the open source licenses in a repository against the practice's open source (OSS) policy, so the code goes there.

```
/ip-legal:ip-clause-review [file]
/ip-legal:oss-review [repo / file list]
```

The oss-review skill flags license obligations and incompatibilities but does not approve a commercial-use decision, which engineering and legal make together.